# Review notes: a rollout plan for Vercel in Claude Tag

An admin drafted this plan for connecting Vercel to Claude Tag, where team members mention `@Claude` in channels:

> 1. Generate a Vercel token from my own account.
> 2. Register the Vercel MCP server.
> 3. Save it, then limit it to the deploys channel afterwards.

**Line 1: change the account and the scope.** Claude Tag's Vercel connector has Claude connect with its own credential, not a person's. Create the access token from a dedicated Vercel team member seat, and scope it to the team instead of a personal account.

**Line 2: the integration type is wrong.** This connector is not an MCP server, and it is also not a member's personal claude.ai connector. It calls Vercel's HTTP API. The path to add it is **Organization settings > Claude Tag > Claude's connectors**, then **Add**, then **Vercel**. The admin fills in the connect form and clicks **Connect** to save.

**Line 3: reverse the order.** This would be the first Vercel credential added from the **Claude's connectors** tab. A first credential for a service added there turns on in every workspace and channel as soon as it is saved, so saving first would make Vercel available everywhere right away. Since the goal is narrower reach, review where a new connector applies before clicking **Connect**.

Revised plan:

> 1. Create a team-scoped token from a dedicated Vercel seat.
> 2. Open Claude's connectors, click Add, select Vercel, and fill in the form.
> 3. Review where the connector applies, then click Connect.